"Collect team blockers" and "Run a pulse survey" are two example requests in a Claude marketplace listing, alongside "Monitor employee engagement" and "Submit my daily update". The listing says it helps team leads, remote teams, engineering managers and people/HR managers ask questions of this kind. All four examples come from the entry for Geekbot, an assistant for standups and polls in Slack and Microsoft Teams.